A neuroscience graduate student asks Claude for experiment ideas and gets suggestions that could apply to any lab. The next day, in a new session, he has to describe his project all over again. The Claude Academy course AI Fluency for Scientists (beta) explains the cause: AIs tend to give generic answers unless they have context about the user's work. Its section "Give AI the context and goals it needs" shows what an AI has to know to be helpful and how to make that context persist between sessions. After finishing the section, he would have an AI that already knows his research, his methods and his goals, along with five experiments to try with it.